An esports organization signs a new roster every few months. Its developer wants a single script that gives each squad a collection of Claude extensions, links that collection to the coaches' Git repository, makes the extensions available, and removes the collection when the squad disbands.

Only part of this can go through the Plugins API for Claude Enterprise. The collection is a plugin marketplace, and creating one, connecting it to a repository and deleting it all happen in claude.ai. Those three steps stay outside the script.

The API covers reading and the default. `GET /v1/organizations/plugin_marketplaces` (scope `read:plugins`) finds the new marketplace's ID once it exists. `POST /v1/organizations/plugin_marketplaces/{marketplace_id}` then sets `default_installation_preference` on an organization marketplace, for example to `available`. A member's personal marketplace returns `403` on that request.